A business school lecturer is building a class discussion on whether large and small companies see the same changes in daily work after adopting AI agents. He needs a comparison by size for his handout.

The 2026 State of AI Agents Report supplies one. Asked what employees spend more time on since deploying AI agents, enterprises were the most likely to name strategic or creative work: 70%, against 65% of mid-market companies and 57% of startups and small and mid-sized businesses (SMBs). Enterprises also led on learning new skills, at 74%, compared with 71% of mid-market companies and 63% of startups and SMBs. The pattern did not hold for relationship building with clients or colleagues, where mid-market companies led at 62%, ahead of enterprises at 58% and startups and SMBs at 52%.